Two developers at a game studio each want Claude to work with a Model Context Protocol (MCP) server. One has a hosted issue tracker server reachable by URL and wants only its tools. The other has a level editor server that runs on her own machine and offers prompts and resources as well.

Claude Platform has a different route for each. The Claude API's `mcp_servers` parameter lets Claude connect directly to remote MCP servers. It fits when the server is accessible by URL and tool support is all that's needed, which matches the issue tracker.

The level editor calls for the MCP helpers in the Anthropic TypeScript SDK: `mcpTools`, `mcpMessages`, `mcpResourceToContent` and `mcpResourceToFile`, imported from `@anthropic-ai/sdk/helpers/beta/mcp`. These convert MCP types to Claude API types. They are the choice for local MCP servers, for prompts or resources, and for more control over the MCP connection.